**Q: I've configured a remote MCP server in Claude Code that needs sign-in, but I haven't signed in yet. Has Claude Code already registered an OAuth client with that server?**

On version 2.1.265 or later, no. Claude Code 2.1.265, released September 8, 2026, improved how it deals with remote MCP (Model Context Protocol) servers that need sign-in: it stopped registering an OAuth client with them until you actually authenticate.

Having the server in your configuration therefore doesn't trigger the registration, which waits for you to go through authentication. The improvement was stated for remote servers that require sign-in. If you operate such a server and expect to see a client registration from a user, check that the user has authenticated.